The `custom-connector` skill in the Claude for Manufacturing plugin treats it as common for customer IT to refuse any access to a system. In that case it calls for a named escalation path rather than a stalled build. According to the skill, Tier 7 of its access ladder, a scheduled export, usually unblocks the situation through an export request, "because IT is far more willing to schedule a report than issue credentials."